A data analyst drops in some ERP export files and asks to see how their columns line up with the plant's combined dataset. She wants the result in front of her, not a pointer to another file. The custom-connector skill in Claude for Manufacturing covers her case. Its short, decision-first reply layout is only for a plan or "how do we connect" request. A request to set up, build, map files, test a connection, register or verify one, or a question about one system, is answered in full in the reply. When the person asked for any of those, the field mapping onto the dataset's own column names, its transforms and the test results are always in the reply, even if a recommendation leads. The plan file still holds the ladder. Setup steps for a Tier 1 or 2 system (vendor or community MCP) also stay in the reply, because the admin acts on them.